Before any valve opens in a greenhouse irrigation controller, a grower must approve what Claude asked for. The developer, working in Go, has only described functions to Claude through tagged structs and wonders whether that is required here too.

When a tool call needs a person's approval first, a manual tool-use loop on the Claude Messages API fits. In the Claude Go SDK (`github.com/anthropics/anthropic-sdk-go/v2`), each tool in such a loop is an `anthropic.ToolParam` with three parts: a `Name`, a `Description` wrapped in `anthropic.String(...)`, and an `InputSchema`. The schema's `Properties` field is a plain `map[string]any`, so no struct tags are needed.

```go
valveTool := anthropic.ToolParam{
    Name:        "open_valve",
    Description: anthropic.String("Water a zone for some minutes"),
    InputSchema: anthropic.ToolInputSchemaParam{
        Properties: map[string]any{
            "zone":    map[string]any{"type": "integer"},
            "minutes": map[string]any{"type": "integer"},
        },
    },
}
```

Struct tags belong to the beta tool runner, which generates schemas from `jsonschema` tags.